**Q: Everything was fine until I ran `ant auth login --profile research` for our second organization. Now Terraform errors out before it even plans. I thought that login only affected my aliased `research` provider block?**

It affects more than that. Each login makes its profile the active one, so an Anthropic Terraform provider block on the Claude API that sets no `profile` now uses the research profile as well, unless an environment variable earlier in the credential lookup order takes precedence. Because that profile belongs to a different organization than the one in the block's `organization_id`, the provider halts with an error ahead of any plan or apply. Switch the active profile back:

```bash
ant profile activate default
```

An aliased block with `profile = "research"` keeps using the research profile.